**Decision guide: where an item goes in a `k12-lesson-differentiation` lesson**

The `k12-lesson-differentiation` skill in the GitHub repository anthropics/k12-teacher-skills has Claude deliver a lesson as Claude Docs and a Design canvas. The canvas is divided into pages, and each page holds artboards, one per printed sheet. The content file is `differentiation.json`.

**Is it a translation or an extra printable?** Give it its own page of the same canvas, as another series of artboards.

**Is it a graphic the teacher projects?** It goes on its own Design canvas page, named "Teacher figures".

**Is it a `callout` in a Claude Doc?** The teacher must be able to spot it at a glance mid-lesson, so it cannot blend into the surrounding script. Use a quote block or a one-cell table, and put the label in bold on the first line.

**Is it a number line or other drawing on a printed page?** Keep its marks and end labels inside its own box and leave room to spare, because anything touching the edge is cut off.

**Is it a cut-out?** Draw it at true size.

**Does it work only on a screen?** Leave it off the page.

**Is it a change requested after delivery?** Update `differentiation.json` first, then act according to where the content appears:

- In a Claude Doc, edit just that part. Wording that differs from what Claude wrote is a person's edit and stays, unless it is the part Claude was asked to change.
- On the canvas, read each affected artboard, preserve the teacher's edits, change only what was asked and rewrite just that artboard. Never recreate the canvas.